**Worked example: ordering the decisions for a meeting integration**

Suppose a developer is planning an integration that combines a video experience with Zoom Phone. The Zoom plugin for Claude, a partner-built plugin in Anthropic's knowledge-work-plugins repository, has a preflight runbook for its `general` skill that puts the planning into four ordered steps.

**Step 1: product path.** The runbook's options include `REST`, `Meeting SDK`, `Video SDK`, `Apps SDK`, `Phone` and `Contact Center`, among others. The developer picks `Phone` readily but hesitates between the Meeting SDK and the Video SDK. The runbook's decision tree settles that doubt by UX model, so the question to answer is whether users should see the Zoom meeting UI or a fully custom session.

**Step 2: auth flow and scopes.** Next the developer maps how the app is authorized and which permissions, called scopes, it needs. The choice between User OAuth and Server-to-Server OAuth gets validated now, before any implementation, and the required scopes are documented in each use-case.

**Step 3: event model and correlation IDs.** The developer defines whether events arrive by `webhooks` or `websockets`, along with correlation IDs, which are identifiers that tie related records together. Since two products are involved, the runbook's advice on event and state handling applies: keep the use-case assumptions explicit when combining products, and store cross-system identifiers (meeting, session, call and engagement IDs) for traceability.

**Step 4: deployment and monitoring.** Last, the developer validates the deployment model and the operational monitoring requirements.